**Q: Newbie here. After I attach a memory store, do I have to write a prompt telling my agent where its notes live and how to open them?**

Claude Managed Agents covers the basics for you. An attached memory store (a public beta feature holding text documents that persist across sessions) is mounted into the session's container as a filesystem directory, and a note in the system prompt tells the agent that the mount is there. Reading and writing happen through the ordinary file tools the agent uses on other files. What remains for you is explaining the contents: the store's `description` is passed to the agent, so write it with the model as the reader.